**Q: If one meeting shows up on several calendars and in a recap email, does the claude-for-legal chronology skill list it several times?**

No. The `/chronology` skill in the litigation-legal plugin of Anthropic's claude-for-legal GitHub repository has a de-duplication step, Step 4 of its workflow. That step instructs Claude to merge an event found in multiple documents into a single timeline entry. The skill's own example is a meeting that sits on three calendars and produces a summary email, which counts as "one event with four sources", not four events. None of the documents is dropped in the merge, because the merged entry cites all of them.